**Case study: the keep-alive sessions that Anthropic set aside**

A keep-alive request holds a 5-minute Claude API prompt cache open during idle time by resending the unchanged prefix with `max_tokens: 0`. Anthropic's tests sent one every 4 minutes. In the sessions with 45-minute pauses, some of these requests were lost on both models tested, for different reasons.

**Claude Fable 5.1: refusals.** Three sessions on August 26, 2026, sent each keep-alive request a single time and lost some of them to rate-limit refusals. Those sessions are not in the reported mean. Six further sessions repeated any refused request within two seconds, and they produced the figure of $0.71 USD per 5-issue session.

**Claude Fable 5.2: timeouts.** Here the test client allowed a keep-alive request 30 seconds and had no retry. It gave up on 3 requests out of 886 across all schedules, and all three fell in 45-minute-pause sessions. Each time, the cache expired and the following keep-alive request wrote the prefix again. Two sessions were affected and left out, leaving a four-session mean of $0.65 USD.

**What the exclusions change.** The ranking holds with or without them. With 45-minute pauses the 1-hour cache was already cheaper than keep-alive, at $0.59 USD per session on Claude Fable 5.1 and $0.53 USD on Claude Fable 5.2. Putting the two affected Claude Fable 5.2 sessions back raises keep-alive to $0.73 USD and widens the gap to $0.20 USD. Even that is well below the plain 5-minute cache, which cost $1.43 USD on Claude Fable 5.2 and $1.68 USD on Claude Fable 5.1.